**What to do after discovering a malicious MCP server**

A person using Claude custom connectors might become aware that an MCP (Model Context Protocol) server is malicious, for example because it hides instructions meant to make Claude take unintended actions. That server should be reported. The value to select as the Asset in the report is https://github.com/modelcontextprotocol, and the report goes to the vulnerability disclosure program run by Anthropic.